A developer-experience manager wants to see only the skills her programmers use while coding, with no activity from other Claude surfaces mixed in. Her first guess at the product label was a display name with a space in it.

The Claude API's Get Skill Usage endpoint (Claude Enterprise plan, API key with the `read:analytics` scope) accepts a fixed list of values for the `product` dimension of its `filter[]` parameter: `chat_cowork_unified`, `chat`, `claude_code`, `cowork` and `office_agent`. Hers is:

```
GET /v1/organizations/analytics/skills?filter[]=product:claude_code
```

One value is conditional: `chat_cowork_unified` is accepted only where Chat and Cowork unified is available. She should also leave `order_by` off this request, since combining it with a `product` filter returns 400.